**Q: I already added `APPDATA` to the `env` key for my server on Windows and relaunched Claude Desktop, but `npx` still fails. What have I missed?**

Check whether npm is installed globally. On Windows, the `npx` command that Claude Desktop uses to start a Model Context Protocol (MCP) server, such as the Filesystem Server, may continue to fail without a global npm install, even after the `env` change in `claude_desktop_config.json`.

The test is simple: if npm is already installed globally, `%APPDATA%\npm` exists on your system. If you can't find it, install npm globally with this command:

```bash
npm install -g npm
```